`GetDefaultQueryQuestions()` is a method of `IMeetingSendQueryHandler` in the Zoom Meeting SDK for Windows. It returns suggested questions for AI Query, the AI Companion Q&A feature, as an `IList<const zchar_t*>*`. The handler arrives in the `onQueryStateStarted` callback. The Zoom plugin's AI Companion example in anthropics/knowledge-work-plugins checks the list for null, then loops with `GetCount()` and `GetItem(i)` so each question can be displayed in the UI.

```cpp
IList<const zchar_t*>* defaultQuestions = 
    pHandler->GetDefaultQueryQuestions();
if (defaultQuestions) {
    for (int i = 0; i < defaultQuestions->GetCount(); i++) {
        const zchar_t* question = defaultQuestions->GetItem(i);
        // Display in UI
    }
}
```